Section D.4 of Anthropic's Commercial Terms of Service has a consequence for customers using customer-managed encryption keys (CMEK). A violation of it, or of equivalent terms in the customer's other applicable agreement with Anthropic, is one of three narrow cases in which Anthropic may preserve specific records under Anthropic-managed encryption. The other cases are records Anthropic is required by law to retain and exigent risk of serious harm.